Claude may answer in a Claude Tag channel that has a Slack guest in it once the channel's stored `restrict` policy is cleared. Leaving the policy out of `settings` is enough for Terraform to clear it, even on the first apply, so a policy that should stay has to be added to `settings`. The warning concerns `guest_policy` on `anthropic_beta_claude_tag_slack_channel`, a resource of the Anthropic Terraform provider.